Notion Product Manager Eric Liu said that customers "were willing to jump through hoops to have a native experience of agents within Notion, and Claude was the one people wanted most." After a demo of agents working on a kanban board went viral, Notion customers had built their own integrations with webhooks and custom servers to get Claude running inside Notion. Notion then integrated Claude Managed Agents to offer that experience natively.